**What shape should my server's `tasks/result` reply have while the task is waiting on the user, going by SEP-2322?**

The persistent workflow example of MCP proposal SEP-2322 (Multi Round-Trip Requests, created 2026-02-03) sets `"resultType": "input_required"` and returns `inputRequests`, a map keyed by name. Here the entry is an elicitation, a request for user input:

```json
{
  "id": 3,
  "jsonrpc": "2.0",
  "result": {
    "resultType": "input_required",
    "inputRequests": {
      "echo_input": {
        "method": "elicitation/create",
        "params": {
          "mode": "form",
          "message": "Please provide the input string to echo back",
          "requestedSchema": {
            "type": "object",
            "properties": { "input": { "type": "string" } },
            "required": ["input"]
          }
        }
      }
    }
  },
  "_meta": {
    "io.modelcontextprotocol/related-task": {
      "taskId": "echo_dc792e24-01b5-4c0a-abcb-0559848ca3c5"
    }
  }
}
```

The `_meta` entry `io.modelcontextprotocol/related-task` holds the `taskId`. The current MCP specification overrides this historical design where they differ.